All containers are written up in Compose, and a developer for a film festival's screening planner needs one more thing: the URL to give Claude. He nearly uses `http://hello-mcp:9000`, the address he sees in his own config.

That address is the proxy's route target inside the Docker Compose setup. In the quickstart for MCP tunnels on Claude Platform (research preview), the proxy config `config/mcp-proxy.yaml` includes:

```yaml
routes:
  echo: http://hello-mcp:9000
```

The value names the sample MCP server's Compose service, `hello-mcp`, and the port it serves on, 9000. The key is `echo`, and Claude calls the server at `https://echo.<your-tunnel-domain>/mcp`. With a domain like `abcd1234.tunnel.anthropic.com`, the URL would be `https://echo.abcd1234.tunnel.anthropic.com/mcp`. The server is reachable there even though nothing on his machine is listening on a public port.